**I'm reviewing a draft with a long bibliography, and a few entries look suspicious to me. Can the OpenAlex plugin help Claude tell me which ones are bad?**

That is the job of check-references, one of the skills in the OpenAlex plugin for Claude. It takes a reference list or a set of citations and checks them against OpenAlex, an index of scholarly research that the plugin's marketplace listing describes as free and open. The skill flags three kinds of entry: references that don't exist, references that don't match, and references that were retracted. It is meant for cases such as yours, where a user pastes a bibliography or citations into the conversation.